**Q: What happens right after I type `/claude-api build-eval`? Never used it.**

An interview starts. The command asks you questions and works through approvals with you, and its first question is what you want to measure in your Claude app. You can answer that question in advance by passing an argument, for example:

```
/claude-api build-eval the product description generator
```

The text after the command is treated as your answer to the opening question, and it gets confirmed with you instead of being asked from scratch. With no argument, you are simply asked which use case or feature you want to evaluate. The rest of the interview leads to a runnable eval: input examples, a way to run the app on each, and a way to grade the outputs.